**Q: Hi! I'm new to agents and working through the Agent SDK workshop. My agent sits there for a while before answering, and it got noticeably slower in Stage 2. Did I break something?**

Probably not. In Anthropic's anthropics/agent-sdk-workshop repository, some slowness is normal. The first API request takes a few seconds to warm up, and later requests are faster. Stage 2 uses sub-agents, which are agents that the main agent delegates work to, and each sub-agent spawn is its own API round-trip. Two sub-agents easily add 5–10 seconds, and that is expected.

To rule out a network problem, send a plain request:

```bash
curl https://api.anthropic.com/
```

Also look at the console: repeated failed tool calls point to a mistyped tool name rather than ordinary delay.